The upgrade that follows a rollback to 0.16.x or earlier brings session files back for self-hosted Claude Managed Agents on Docker Compose. Those old releases leave session volumes unmounted, so files are missing from `/workspace` in the meantime. Once you upgrade, the files reappear as they were before the rollback. This holds only for sessions that were not archived, deleted, or lost in a database restore. The upgrade deletes the volumes of those sessions, so copy them first.